A consultant is writing a rollout checklist for companies that use Claude on Enterprise plans. For the item on team usage reporting, he wants to list the setups in which it cannot be used.

The feature is smart reports, which show the work getting done with Claude, what it costs, and where sessions run into friction. When Anthropic announced the beta on September 10, 2026, it named the exclusions. Smart reports weren't available at that time with customer-managed encryption keys, with HIPAA configurations, or with Access Transparency. They also weren't available for Claude Code in organizations with zero data retention.

His checklist keeps the fourth exclusion separate because it is worded more narrowly: it names Claude Code specifically, one of three products a report can include alongside chat and Cowork. He dates the list September 10, 2026, since Anthropic described these limits as current ones.